Capitalization has no bearing on whether two header names match in the `anthropic` Python SDK 1.x. A header written as `X-Job-Id` in one place is replaced by a later `x-job-id`, and removing it with `omit` succeeds under either spelling. This holds across all four places where custom headers can be supplied: `extra_headers`, `with_options(default_headers=...)`, `default_headers` and `ANTHROPIC_CUSTOM_HEADERS`.